`aws-external-anthropic:ListAccountRateLimitIncreaseRequests` and `aws-external-anthropic:CreateAccountRateLimitIncreaseRequest`, the IAM actions for requesting higher rate limits on Claude Platform on AWS, are account-scoped. Each must be allowed by a statement containing `"Resource": "*"`. A statement that targets workspace ARNs grants neither one, even when it uses a `List*` or `Create*` wildcard. Both come with the `AnthropicFullAccess` managed policy. For any other policy, AWS managed ones included, open the policy document and check.